The `anthropic.environment.work` span stands for a single work item in a Managed Agents self-hosted sandbox, where your sandbox runs the tools. The environment worker in the Anthropic Python, TypeScript, and Go SDKs groups its other OpenTelemetry spans under it: one for every tool that it runs and one for every request that it sends. When a request delivers a tool result, the Claude API's span for that request nests under the request's SDK span.